The model picker in Claude Desktop connected to Claude for Government lists the models your organization gives you. Its contents therefore depend on your organization. If signing in works but the model picker has nothing in it, ask your organization's owner to check your access.